Batch renders at an animation shop run overnight, so the studio's identity provider stamps its tokens as valid for eight hours. Lena, who is connecting that provider to Anthropic, needs those longer tokens to be allowed.

In the Claude API's beta Create Federation Issuer endpoint (`POST /v1/organizations/federation_issuers`), which registers an OIDC issuer for workload identity federation, `max_jwt_lifetime_seconds` caps the spread between an assertion's `iat` and `exp` claims. An assertion is the JWT presented for exchange. The default is 3600 seconds (1 hour), too short for her tokens, and the allowed range is 1 to 176400 seconds, or up to 49 hours. Eight hours is 28800 seconds:

```json
{
  "issuer_url": "https://idp.studio.example",
  "name": "render-farm",
  "max_jwt_lifetime_seconds": 28800
}
```

Her provider's assertions must also carry both `iat` and `exp`. One that lacks `iat` is rejected whatever the cap.